Inconsistent PDF formats and manual data entry are two problems in insurance work that Newfront addresses with one system. AI pulls structured data out of complex loss run documents, so professionals can process them automatically, and information moves between modern and legacy platforms with no manual entry. Anthropic's case study, which covers Newfront's deployment of Claude, calls this system the insurance management platform.